**Registering an issuer that publishes OIDC discovery**

Most managed identity providers, such as GitHub Actions, Entra ID, EKS, GKE and Cloud Run, serve a standard OIDC discovery document on the public internet. Claude Platform's Workload Identity Federation can locate their signing keys from it by loading `/.well-known/openid-configuration` under `issuer_url` and following `jwks_uri` to the key set (JWKS). If the document sits at a different base URL, the optional `discovery_base` replaces `issuer_url` for that fetch. This behavior is the default `jwks` mode, named `discovery`:

```json
{ "type": "discovery", "discovery_base": "https://..." }
```